**Q: I'm new to contributing to terraform-provider-anthropic, and I keep seeing "breaking change" in reviews. How does the project define it?**

The Anthropic Terraform provider's REVIEW.md defines it by comparing two builds. The base is the branch that a pull request targets, and the file tells reviewers to treat it as released. The head is the code with the pull request's changes. A provider has three things to stay compatible with:

1. the configurations people wrote,
2. the state Terraform recorded for them under the old provider,
3. what an apply did.

A breaking change is anything that makes one of those three work worse with a provider built from the head than with one built from the base.